**Migration checklist: does the prompt need a line item?**

*I've upgraded Claude models several times by swapping the model name and rerunning tests. I never touched the prompt. Missing anything?*

Add a prompt audit to the checklist. Review your prompts against the Claude model you run today, then repeat the review at each model change. Every model generation responds to prompts differently, so a prompt that has lived through several upgrades collects text aimed at models you have since dropped. Finding that text is a free win on the Claude Platform, meaning it cuts spend without giving up quality. In Claude Code, the bundled Claude API skill does the review with one command:

```text
/claude-api prompt-audit
```